"Did Claude do the task well?" and "Did using Claude help the business?" are answered with different numbers. For a customer support chatbot, query comprehension accuracy of 95 percent or higher speaks to the first question, while a customer satisfaction score of 4 out of 5 or higher speaks to the second. Developers work with the support team to settle on such measurable benchmarks and goals and to write detailed evaluations. The result is the chatbot's success criteria, split into task performance and business impact.